**Q: How do I tell which version of a memory is the current one? I can't find any "latest" marker.**

No such marker exists, because memory versions have no flag that marks the latest one. Use `memory_version_id` from the `anthropic_beta_bedrock_memories` data source in the Anthropic Terraform provider. Each memory in `items` carries this read-only string, of the form `memver_...`, and it is the ID of the memory version that holds the memory's current content. Compare the IDs of the memory's versions with this field. The version whose ID equals `memory_version_id` is the one holding the current content.